**Coming from APIs that merge partial updates by key: does Claude Tag match `headers` entries by name and patch just that one?**

It doesn't merge. In a Claude Tag Bundle credential update, each list that you send replaces the stored list. For a `bearer` credential, the type that sends an API key or token in an HTTP header, this means a rotation has to include every header that the credential needs, even those whose values are staying the same. A header left out of the `headers` list you send is no longer in the stored list.

The keep-what-you-omit rule applies to fields you leave out of the request, not to entries within a list. This is the behavior of the Claude Tag API, in beta for Claude Enterprise organizations only.